**Q: My client for Managed Agents on Amazon Bedrock only looks for `agent.tool_result` when reading a thread's events. I figured built-in tools always report back under that type, so that's enough, isn't it?**

It isn't. In Anthropic's beta Managed Agents API for Amazon Bedrock, the result of a built-in tool call can be either a `user.tool_result` event or an `agent.tool_result` event, so client code must handle both. A client that watches for one type alone can miss results that arrive as the other. The rule covers both ways of reading a session thread's events, listing and streaming:

```
GET /anthropic/v1/sessions/{session_id}/threads/{thread_id}/events
GET /anthropic/v1/sessions/{session_id}/threads/{thread_id}/stream
```

Add handling for `user.tool_result` alongside `agent.tool_result` wherever your code consumes either endpoint.